**`onVideoAlphaChannelStatusChanged` in the Zoom Windows Meeting SDK**

`onVideoAlphaChannelStatusChanged(bool isAlphaModeOn)` is the callback that reports changes to alpha channel mode, the Zoom Windows Meeting SDK feature that provides a mask for removing participant backgrounds. An app receives it by implementing `IMeetingVideoCtrlEvent` and overriding the method. Its boolean argument says whether the mode is on. The Zoom plugin's raw video capture guide gives this listener:

```cpp
class VideoCtrlEventListener : public IMeetingVideoCtrlEvent {
public:
    void onVideoAlphaChannelStatusChanged(bool isAlphaModeOn) override {
        std::cout << "[ALPHA] Alpha channel mode: " 
                  << (isAlphaModeOn ? "ON" : "OFF") << std::endl;
    }
    
    // ... other IMeetingVideoCtrlEvent methods
};
```